A medical monitor is asked whether one case of Stevens-Johnson Syndrome can be enough to suspect a study drug.

It can. 21 CFR 312.32(c)(1), quoted in the FDA clinical protocol template in Anthropic's clinical-trial-protocol skill, gives three examples of evidence suggesting a causal relationship between drug and adverse event:

- (A) A single occurrence of an uncommon event known to be strongly associated with drug exposure, such as angioedema, hepatic injury or Stevens-Johnson Syndrome.
- (B) One or more occurrences of an event not commonly associated with drug exposure but otherwise uncommon in the exposed population, such as tendon rupture.
- (C) An aggregate analysis of specific trial events, such as known consequences of the underlying disease or events common in the study population independent of drug therapy, indicating that they occur more frequently in the drug treatment group than in a concurrent or historical control group.

Her case matches (A).